**Three `fallback_credit_token:` errors about where a retry came from**

These messages all report that a retry was sent from somewhere other than the place where the refusal happened:

```text
fallback_credit_token: does not belong to this workspace
fallback_credit_token: does not belong to this organization
fallback_credit_token: was issued on a different platform
```

Each is a 400 `invalid_request_error` from fallback credit, the Claude Platform beta (`fallback-credit-2026-07-01`) that avoids paying twice to cache a refused conversation. In order, they point to another workspace, another organization and another platform. On Amazon Bedrock and Claude Models on Google Cloud (Google managed), the second message ends with `this account`.